**A menu that pops open while switching languages**

A translator on a Linux machine with the GNOME desktop writes in Greek and English and switches keyboard layouts with Alt+Shift dozens of times an hour. In Claude Desktop, the application menu kept opening when he switched, interrupting his typing.

Updating Claude Desktop solves it. Version v4.4212.0 (2026-10-29) removed opening the application menu by pressing Alt on its own on GNOME, so that switching keyboard layouts with Alt+Shift no longer opens it. The change was specific to GNOME.

It also affects anyone on GNOME who tapped Alt on purpose to reach the menu, because that key press no longer does so. F10 still opens the application menu, so the translator keeps Alt+Shift for layouts and presses F10 when he wants the menu from the keyboard.